Transcripts and Safety Cases share a destination in customer-owned storage for Enterprise Frontier Safeguards (EFS, in beta). Transcripts are readable copies of prompts and responses, and Safety Cases hold identifiers and details such as status and policy categories. Both go to the same bucket, and you can't choose one without the other.